In a terminal tool that coaches people through job interviews, the practice question appears all at once after a pause. Its author, whose program is already asynchronous Python, wants the words to show up as Claude produces them.

The streaming helper in the Anthropic Python SDK does this. With the `AsyncAnthropic` client, `client.messages.stream(...)` is opened using `async with`, and the resulting stream object has a `text_stream` that yields the text in pieces. An `async for` loop prints each one. Passing `end=""` keeps the pieces on the same line, and `flush=True` pushes each one to the screen right away.

```python
import asyncio
from anthropic import AsyncAnthropic

client = AsyncAnthropic()


async def main() -> None:
    async with client.messages.stream(
        max_tokens=1024,
        messages=[{"role": "user", "content": "Say hello there!"}],
        model="claude-opus-5-6",
    ) as stream:
        async for text in stream.text_stream:
            print(text, end="", flush=True)
        print()


asyncio.run(main())
```